**The output formats of `/tabular-review` compared**

The `/tabular-review` skill of the corporate-legal plugin (anthropics/claude-for-legal on GitHub) extracts data points from a batch of documents into a table, with each cell backed by a verbatim quote and its location. Step 5 writes that table in three formats.

| Format | When it is written | What it offers |
|---|---|---|
| Markdown | Always | In-session review |
| CSV | Always | One file of values and a companion `_sources.csv` of quotes and locations |
| Excel (`.xlsx`) or Google Sheets | Whichever the user works in | A workbook with quotes on hover and color coding |

Splitting the CSV in two keeps the main file clean while the evidence trail stays complete. For the third format, Claude is told to ask which spreadsheet tool the user works in and not to guess.

Excel and Sheets follow the same workbook structure, described in `references/excel-output.md` and `references/gsheets-output.md`, and differ in tooling. Excel output uses Claude in Excel (Office agent) if it is available, with `openpyxl` as the fallback. Sheets output uses a Sheets MCP if available, the Sheets API via ADC, or a CSV-import fallback.

In either workbook, each data column is paired with a hidden source column that holds the quote and location. Excel surfaces the quote on hover through cell comments, and Sheets does so through notes. White marks answered cells, yellow marks unclear or needs_review cells, and gray marks not_present cells.

A top row carries the work-product header from the plugin config's `## Outputs`. Alongside it, a distribution note warns that the review inherits the reviewed documents' privilege and confidentiality status and that distribution beyond the privilege circle can waive privilege. It advises storing the review with the matter's privileged files and making distribution decisions deliberately.